An agency runs the same appointment-booking bot for two hair salons, each in its own Google Cloud project, both on Claude Haiku 5.5. The bot edits earlier messages. The newer salon's project returns 400 errors, and the older one has been quiet.

Both fail the prefix check, which invalidates thinking blocks whose preceding content changed. With `prefix_mismatch_behavior` unset, the date of first use matters for Claude Fable 5.1, Claude Opus 5.5, Claude Sonnet 5.5, and Claude Haiku 5.5. On Claude Models on Google Cloud (Google managed), the 400 error applies to projects that first used any Claude model there on or after August 31, 2026. Amazon Bedrock applies the same date to AWS accounts.

Projects and accounts that began earlier can get either a 400 or no error, so the older salon isn't exempt. The agency should stop editing history, or handle both outcomes.